An engineering manager has a backlog ticket titled "assistant's calls keep bouncing off our checks", and she wants a before-and-after number before assigning anyone to it.

Strict tool use in the Claude Messages API, the `strict: true` flag that makes tool input match the schema, was measured in a Claude Academy demo recorded in September 2026 on Claude Haiku 4.5 (`claude-haiku-4-5`). At Meridian, a fictional engineering consultancy, 100 plain-language stamp requests went to the `queue_stamp_request` tool, and a Pydantic validator named `StampRequest` checked every call. With a handwritten schema and strict off, the validator rejected 79 of the 100. With the schema generated from the validator and strict on, it rejected none.

Two things changed between the runs, the flag and the origin of the schema, so her ticket should cover both. Results may differ on newer models.